**How often Claude Code file changes are accepted**

To learn how many of Claude Code's proposed file modifications were accepted or rejected for a user, compare `accepted_count` with `rejected_count`. The pair is reported separately for each of four tools, under the keys `edit_tool`, `multi_edit_tool`, `notebook_edit_tool` and `write_tool`, each of type `AnalyticsToolActionCounts`. Those keys live in `tool_actions`, inside `claude_code_metrics`, so accepted write proposals are at `claude_code_metrics.tool_actions.write_tool.accepted_count`. The data comes from `GET /v1/organizations/analytics/users`, which requires a Claude Enterprise plan and the `read:analytics` scope.